# Troubleshooting the reference `PostgresSessionStore`

These entries concern the Postgres reference adapter for the Claude Agent SDK for TypeScript, example code that you copy into a project and that is not maintained as production code. Its `append()` method writes entries with one multi-row `INSERT`, and its `load()` method reads them with `SELECT entry ... ORDER BY id`.

## Loaded entries have their keys in a different order

**Cause.** The `entry` column is `jsonb`, a type that reorders object keys on read-back. The sequence of entries is set separately, by `ORDER BY id`.

**Is it a bug?** No. The `SessionStore` contract asks `load()` for deep-equal results (the same structure and values), not byte-equal ones, and the SDK never byte-compares entries. Avoid byte comparisons in your own code as well.

**Fix, if you need byte-stable storage.** Change the column to `json`, which keeps the text as written, or to `text`.

## The conformance tests are skipped

**Cause.** Postgres has no in-process mock comparable to `ioredis-mock`, so this adapter's conformance tests, which check its behavior against the contract, are live-only. Without `SESSION_STORE_POSTGRES_URL` they skip automatically.

**Fix.** Start a database and set the variable:

```bash
docker run -d -p 5432:5432 -e POSTGRES_PASSWORD=postgres postgres:16-alpine
cd examples/session-stores/postgres
npm install
SESSION_STORE_POSTGRES_URL=postgresql://postgres:postgres@localhost:5432/postgres \
  npm run test:live
```

## The test table is gone after a run

**Cause.** This is intended. Every live run creates a table with a random suffix and issues a `DROP` for it on teardown.